Three claims show whether a Google Cloud workload's identity token lines up with its Workload Identity Federation configuration on Claude Platform. The issuer, `iss`, should read `https://accounts.google.com`. The audience, `aud`, should read `https://api.anthropic.com`. The service account address, `email`, should equal what the federation rule lists. To see them before trying the token exchange, run this inside the workload, where it pulls a token from the metadata server and decodes it with `jq`:

```bash
curl -sS -H "Metadata-Flavor: Google" \
  "http://metadata.google.internal/computeMetadata/v1/instance/service-accounts/default/identity?audience=https://api.anthropic.com&format=full" \
 | jq -rR 'split(".")[1] | gsub("-";"+") | gsub("_";"/") | @base64d | fromjson'
```